**Q: I run outbound at a small company and I'm curious about the reply-handling agent OpusClip was planning. My guess is it just sorts replies into buckets and leaves all the writing to the reps. Is that right?**

Only half of it. Sorting is part of the job: the agent OpusClip was building toward triages inbound campaign replies by classifying their intent. It also drafts responses, and it writes them in the voice of each AE (account executive). This reply-triage agent was one of three proactive agents that OpusClip's B2B revenue team, which builds its workflows with Claude Code, was working toward as it moved away from tools that wait for a slash command or a scheduled report. The other two were a pre-call research agent and an account-health watcher.